An empty-looking `/workspace` after you return self-hosted Claude Managed Agents to release 0.16.x or older on Docker Compose doesn't mean that the data was erased. You can still copy the missing files from disk. Anything written there now is different: it survives only as long as the sandbox keeps running. Both behaviors have one cause, which is that those releases leave session volumes unmounted while the volumes remain in place.